An HTTP 400 status alone does not distinguish the specific failures that can occur when listing files through the Claude API's beta Files API, because four error codes share it. They are `organization_on_hold`, `cmek_key_network_blocked`, `cmek_key_disabled` and `claude_code_key_creator_not_member`. Error handling for `GET /v1/files` (List Files) tells them apart by reading `error.details.error_code` from the response body, and it also has to allow for the general HTTP errors that any method can return.